**`100% packet loss` is the only passing result between sandbox pods**

A report of `100% packet loss` is the proof that pings are blocked in a self-hosted Claude Managed Agents cluster on Kubernetes. Other errors show nothing and call for a fix and another attempt.

The result comes from `kubectl -n cma exec <first-pod-name> -c worker -- ping -c 2 -W 2 <second-pod-address>`, run between two live sandbox pods in which no command has been executed by a session. Names and addresses come from `kubectl -n cma get pods -l anthropic.com/role=sandbox -o wide`. With fewer than two suitable pods, messaging two new sessions of a tool-less agent provides them.